An API-catalog product shows a small data-handling badge beside every URL path it indexes. Its developer has reached the part of Claude Platform where an agent clones a repository and opens pull requests, and she needs to know which paths get a badge and what the badge says.

The feature is GitHub access in Claude Managed Agents, currently in beta. Its data-handling status applies to three endpoints:

- `/v1/agents`
- `/v1/sessions`
- `/v1/environments`

All three carry the same two labels. For HIPAA, the status is not eligible, which holds for all Managed Agents sub-features. For zero data retention (ZDR), the status is also not eligible, except for self-hosted Managed Agents under Legacy ZDR, so the badge needs a footnote for that case. The tooltip can add that sessions are stateful resources whose transcripts persist until the developer deletes them.